**Where the `504` errors after long thinking come from**

The `504` errors that a proxy logs after a long thinking pause belong to non-streaming requests. Claude Code sends those requests, and retries, once it has ended the original stream, and a slow answer runs into the proxy's timeout. On a Claude apps gateway upstream other than `provider: anthropic`, that original stream lasts roughly 12.5 minutes under Claude Code's default settings. Throughout that time it holds nothing but pings after the first response event, which is named `message_start`.